Etsy sellers who want to handle their orders through conversation have a plugin for that in the Claude marketplace on claude.com. It covers five everyday jobs: deciding which orders to ship first, building a packing list, reviewing personalization before an item is made, adding tracking numbers, and replying to "where is my order" questions. No tracking number is sent until the seller approves it, according to the listing. The plugin is called Order Management for Etsy.